The skill-development skill in Anthropic's plugin-dev plugin names five common improvements for iterating on a Claude Code plugin skill. They are strengthening the trigger phrases in the description, moving long sections from SKILL.md to references/, adding missing examples or scripts, clarifying ambiguous instructions, and adding edge case handling. Trigger phrases are the specific user queries written into the skill's frontmatter description.